Marta, a graduate student in ecology, asked Claude early in a long chat to turn her field measurements into an Excel workbook. She never saved it. Dozens of messages later, after working through charts and a draft Word report, she needs the workbook and assumes she must ask Claude to make it over again.

She doesn't have to. The workbook came from Claude's code execution and file creation capability, and files made this way stay available for download for the whole of the conversation. Marta can return to the earlier file in that chat and download it, or save it directly to Google Drive. Skipping the rebuild also spares her plan's usage limit, since creating files takes more of it than normal chats do. The capability works on Free, Pro, Max, Ultra, Team and Enterprise plans, with downloads limited to 30MB per file.